# How to set up the server for a minimal picker widget

The `build-mcp-app` skill in the `mcp-server-dev` plugin (anthropics/claude-plugins-official) includes a scaffold for an MCP app, a server that also serves a widget for the chat host to render in an iframe. Its example is a contact picker.

**1. Install the dependencies.**

```bash
npm install @modelcontextprotocol/sdk @modelcontextprotocol/ext-apps zod express
```

**2. Create two files.** The server goes in `src/server.ts`, where `registerAppTool` registers the tool and `registerAppResource` registers the `ui://` HTML resource. The widget goes in `widgets/picker.html`.

**3. Inline the ext-apps browser bundle.** The scaffold treats bundling as mandatory because the iframe's CSP (Content Security Policy) blocks script fetches from a CDN. It reads the bundle with `readFileSync`, rewrites the trailing `export{...}` statement into a `globalThis.ExtApps={...}` object, and substitutes the result for a placeholder in the HTML.

```typescript
const require = createRequire(import.meta.url);
const bundle = readFileSync(
  require.resolve("@modelcontextprotocol/ext-apps/app-with-deps"), "utf8",
).replace(/export\{([^}]+)\};?\s*$/, (_, body) =>
  "globalThis.ExtApps={" +
  body.split(",").map((p) => {
    const [local, exported] = p.split(" as ").map((s) => s.trim());
    return `${exported ?? local}:${local}`;
  }).join(",") + "};",
);
const pickerHtml = readFileSync("./widgets/picker.html", "utf8")
  .replace("/*__EXT_APPS_BUNDLE__*/", () => bundle);
```

**4. Serve MCP over HTTP.** An Express `POST /mcp` route builds a new transport for every request, closes it when the response emits `close`, connects the `McpServer` instance (`server`) to it and hands over the request. The app listens on `process.env.PORT`, or on 3000 when that is unset.

```typescript
const app = express();
app.use(express.json());
app.post("/mcp", async (req, res) => {
  const transport = new StreamableHTTPServerTransport({ sessionIdGenerator: undefined });
  res.on("close", () => transport.close());
  await server.connect(transport);
  await transport.handleRequest(req, res, req.body);
});
app.listen(process.env.PORT ?? 3000);
```

**5. Change the transport for local-only apps.** When the widget app drives a desktop application or reads local files, use `StdioServerTransport` instead and package the app with the `build-mcpb` skill.